# Troubleshooting: prompt cache misses on requests that use Agent Skills

**Symptom.** A Claude API application uses prompt caching, which reuses a repeated prompt prefix, together with Agent Skills listed in the Messages API `container` parameter. Requests that were expected to hit the cache miss it.

**Why Skills matter.** The Skills you list become part of the system prompt, rendered in a fixed order. The same list gives the same prefix, and a different list gives a different one.

**Cause 1: the list changed.** One request carried only the Excel Skill, and the next added PowerPoint. In Python:

```python
first = {"skills": [{"type": "anthropic", "skill_id": "xlsx", "version": "latest"}]}

second = {
    "skills": [
        {"type": "anthropic", "skill_id": "xlsx", "version": "latest"},
        {"type": "anthropic", "skill_id": "pptx", "version": "latest"},
    ]
}
```

Moving from `first` to `second` is a miss. Send a consistent list, in a consistent order, on every request. When the work really covers both analyzing data and building a presentation, the two Skills belong together. The same applies to a Word report with PDF export, or custom domain logic with document generation. Padding the list with Skills that go unused is the wrong fix, since unused Skills impact performance.

**Cause 2: a new version was published.** Your code is unchanged, but a custom Skill is referenced as `"latest"` or has no `version` at all. Such requests run the newest version, and an upload by anyone in the workspace takes effect at once. If the new version changes the Skill's description, the cached prefix can be invalidated. Pin the custom Skill to a `skver_...` version ID to avoid this, and keep `"latest"` for development, where picking up new versions automatically is what you want.